**`BetaMessage`, `BetaContentBlock` and other prefixed types (C# SDK)**

`BetaUserMessageParam`, `BetaMessage` and `BetaToolUseBlock` are message and block types in the `Anthropic.Models.Beta.Messages` namespace of the Anthropic C# SDK (13.1.0). Types of this kind carry the `Beta` prefix, and so do all block param types, which describe content blocks sent in a request. `BetaContentBlock` is the type of the blocks in a response from the beta Messages endpoint of the Claude API. The unprefixed `ContentBlock` is not the type to use for them.

```csharp
BetaMessage resp = await client.Beta.Messages.Create(betaParams);
foreach (BetaContentBlock block in resp.Content)
{
    // narrow each block with a TryPick* method
}
```